**Who does what in risk detection: Claude, your server, and your team**

Three parties share the work of risk detection, the feature of self-hosted Claude Managed Agents that reviews agents' sessions every day and reports risky behavior. Knowing which party owns each step tells you where to look when you need something changed. Some servers can't run the feature, so confirm availability for yours first.

*Claude is the reviewer.* It receives a session together with the agent's setup and returns findings. The model behind these reviews is Claude Haiku 5.5, reached through your inference provider, and the checks are billed to your organization. Its part ends with the findings; it does not pause agents.

*Your server carries out the actions.* It sends sessions out for review, receives the findings, and passes results and alerts to your team. Pausing an agent is also the server's job, and it does so automatically only when automatic pause has been turned on. The reviews are stored in your database, where each one remains even after the session it describes has been deleted.

*Your team connects email and restores paused agents.* Alerts travel by email, so someone has to connect a mail server, which is a one-time step. From then on, a message tells you when a daily check finds high-risk sessions or pauses an agent. After an automatic pause, the agent waits for a person: it stays paused until an administrator resumes it.

| Question | Party |
|---|---|
| Who decides that a session looks risky? | Claude Haiku 5.5 |
| Who pauses an agent automatically? | Your server, if automatic pause is on |
| Who resumes that agent? | An administrator |
| Who pays for the checks? | Your organization |
| Where are reviews kept? | Your database |